**Q: Where in a Claude Sonnet 5 review system should low-confidence findings get thrown away? At the moment the same prompt finds bugs and decides which ones survive.**

Preferably later than the finding step, because moving confidence filtering out of that step often helps code review on Claude Sonnet 5. If your harness has a separate stage for verification, deduplication or ranking, say so explicitly in the finding prompt: tell the model that its job at this stage is coverage rather than filtering. If you have no such stage, the report-everything style of prompt, which asks for every issue including uncertain and low-severity ones and says a separate verification step will filter them, can still be used without an actual second step behind it.